The unified Claude experience, the combination of Claude chat and Claude Cowork, runs its agentic work in a cloud environment that Anthropic manages. Because the work lives in the cloud, it continues after the person who started it closes their laptop. That person can pick the task up again later on the web, on desktop, or on mobile.